Because thinking spends output tokens on Claude Sonnet 5.6, an output limit sized for thinking-free answers leaves less space for the reply itself. An application that previously ran without thinking on the Messages API should start at `low` effort, be ready for thinking blocks to show up among the response content, and raise its output ceiling. That ceiling is the `max_tokens` parameter. Java and PHP developers know it as `maxTokens`, while C# and Go developers set `MaxTokens`.